**Q: My report reads `current_value: true` on the workspace folders entry as "folders allowed". That's right, isn't it?**

It is the reverse. The Compliance API update type is `claude_desktop_workspace_folders_disabled` (`ClaudeDesktopWorkspaceFoldersDisabled`), and its value is inverted relative to the setting's label. The Claude Desktop setting "Allow workspace folders" decides whether members may open folders on their computer in the app. In an entry from `GET /v1/compliance/activities`, true means "Allow workspace folders" is off, and false or null means it is on. The same reading holds for `previous_value`. This entry shows the organization turning folder access off:

```json
{
  "type": "claude_desktop_workspace_folders_disabled",
  "current_value": true,
  "previous_value": false
}
```